`fencing.py` is one of the modules of `commerce_common`, the package of shared mechanisms behind the shopping agent and the merchant agent in Anthropic's anthropics/commerce-agents repository. It holds `Fence`, whose job is to sanitize and fence text that the model reads as data. Chip hygiene is the module's other listed responsibility.